Priya maintains a small Model Context Protocol (MCP) server for a sailing club. The volunteer who builds the club's client app keeps messaging her to ask which fields a tool sends back, and she has been answering from a shared note that goes stale.

An output schema removes the need for the note. In an MCP server, a tool's output schema tells clients what shape of data to expect from it. With the TypeScript MCP SDK (2.0.0 or higher), the official weather server example writes these schemas with the zod library as `z.object({...})`, and each `.describe()` call explains a field to whoever reads the schema:

```typescript
import * as z from "zod/v4";

const alertsOutputSchema = z.object({
  alerts: z
    .array(
      z.object({
        event: z.string().describe("The kind of weather event"),
        area: z.string().describe("The area the alert covers"),
      }),
    )
    .describe("Active alerts, empty if there are none"),
});
```

Priya passes the schema as `outputSchema` when she registers the tool.